**Troubleshooting: deprecation warnings around MCP sampling**

**Symptom.** A Model Context Protocol (MCP) client or server logs a deprecation warning when the sampling capability is negotiated, or the sampling types in the schema carry `@deprecated` tags. Sampling is the feature through which a server asks the client for an LLM completion with `sampling/createMessage`.

**Cause.** SEP-2577 (created 2026-04-14, status Final) deprecates Sampling together with Roots and Logging. Implementations SHOULD emit a warning, in logs or developer tooling for instance, when one of these capabilities is negotiated, so the message is expected. Each deprecated schema item also SHOULD receive a JSDoc tag with a brief explanation. The Roots capability shows the pattern:

```typescript
/**
 * Present if the client supports listing roots.
 *
 * @deprecated Deprecated as of this specification version. Will be included
 * in all versions released within one year, then may be removed.
 */
roots?: {
  listChanged?: boolean;
};
```

**Sampling types affected.**

| Type | Role |
| - | - |
| `CreateMessageRequestParams` | Parameters for `sampling/createMessage` |
| `CreateMessageRequest` | Server-to-client sampling request |
| `CreateMessageResult` | Result of the request |
| `CreateMessageResultResponse` | JSON-RPC response wrapper |
| `SamplingMessage` | A message in a sampling conversation |
| `SamplingMessageContentBlock` | Content block union for those messages |
| `ToolChoice` | Controls model tool selection |
| `ToolUseContent` | Tool use content block |
| `ToolResultContent` | Tool result content block |
| `ModelPreferences` | Server preferences for model selection |
| `ModelHint` | Hints for model selection |

**Resolution.** Treat the warning as a signal to plan a migration. Do not respond by rejecting peers that declare sampling, because an implementation that encounters a deprecated capability during the deprecation period MUST still handle it correctly.